**Worked example: triaging a silent CI failure in oncall-kit's INC-2009**

Anthropic's `oncall-kit` repository on GitHub includes a made-up incident thread at `test-fixtures/corpus/threads/INC-2009.md`. Its heading marks it "FICTIONAL — test fixture", so the two participants (Jordan Lee and Dan Kovac), the date of 2026-06-17 and the incident itself are all invented.

**The report.** At 02:24 in the story, Jordan notes that a trunk build "finished suspiciously fast" and that whole test suites look skipped. Jordan sees no alert for it. This is a silent failure in continuous integration (CI): a person noticed it, and no alert was seen to fire.

**The triage.** Dan picks it up and works through these steps:

1. He tests a first guess. Runner capacity is ruled out because the metric `runner.available` is flat.
2. He scopes the problem by comparing the failure rate per pipeline over 6 hours with yesterday's:

   ```
   sum(ci.test.failures) by (pipeline)
   ```

3. He checks the timeline, using the releases feed and the merges to `ci/` paths in the last 2 hours.
4. He pulls one full failure log from the log store and reads it, "not just the summary."
5. He names the root cause: a skip-filter over-match, which he records as the third occurrence.
6. He chooses a revert as the fix and asks Jordan to carry it out.
7. At the message stamped +18m, he reports that metrics are back to baseline and resolves the incident.

Resolution in this fixture comes after the metrics recover, and the recurring nature of the cause is stated in the thread itself.